A staffing plan for an incident at a piano rental business allows five minutes for "undo the shutdown once things look clean." The developer reviewing it has to strike that line.

The business reaches its rental ledger from Claude through an MCP tunnel in Claude Enterprise, and the shutdown in a compromise response is an archive. Archiving is permanent, so the archived tunnel never returns to service. Recovery means replacing the tunnel and adding the organization's connectors again afterward. Those connectors have new URLs, so the addresses that the business used before won't be the ones it uses after the incident.

The corrected plan budgets time for adding the connectors again. It still has the Owner select **Archive** in the tunnel's three-dot menu under **Organization settings > Tunnels**.